On a finance team, Daniel is preparing a comparison of three competitors. He needs statements as the companies reported them, financial indicators, a breakdown by line of business, and daily quotes. Before asking his manager to approve another tool, he wants to know whether it reaches that kind of data.

The Speeda connector in Claude's marketplace includes six tools for financial data:

- `get_as_reported_financial_statements`
- `get_company_financial_indicators`
- `get_company_financial_reports`
- `get_business_segments`
- `get_daily_quotes`
- `get_element_value`

By their names, four of these line up with Daniel's needs: as-reported statements, financial indicators, business segments and daily quotes. The listing also says that Speeda gives access to standardized company financials. Daniel can show his manager the tool list at claude.com/marketplace/plugins/speeda and add the connector there with "Add to Claude".